After an admin sign-in through the `ant` CLI, the active profile is organization-level, which is the wrong kind for agents, environments and other Managed Agents resources under the beta `anthropics/anthropic` Terraform provider on the Claude API. What to do next depends on the earlier setup. A user with no workspace login at all signs in with `ant auth login --profile default`. Everyone else switches to the profile that had been active, or to some other workspace login when no profile or `admin` itself had been active:

```bash
ant profile activate <profile>
```